**Why the FIPS environment variable leaves model traffic in place**

Setting `AWS_USE_FIPS_ENDPOINT=true` for a Claude apps gateway has no effect on where its Amazon Bedrock model requests go. An operator who wants those requests on Bedrock's FIPS endpoint, for example in an AWS GovCloud (US) region such as `us-gov-east-1`, has to name the endpoint on the upstream itself. The address follows the pattern shown here, and the upstream field in `gateway.yaml` that takes it is `base_url`.

```yaml
    base_url: https://bedrock-runtime-fips.<region>.amazonaws.com
```